**How much time did Betty Woods save on project tracking with Claude Cowork?**

Woods, Scaled Success Lead for Global Programs at Miro, said updating her project-tracking Miro table line by line used to take over 90 minutes on Friday mornings, time she spent "acting as a historian." Claude Cowork now handles that documentation in about 10 minutes, by her account. She uses the saved time to draft briefs for the next phase of a project, identify key wins and proactively solve blockers. She told Anthropic: "Cowork took over the busywork of documenting the past so I can focus entirely on strategizing for the future."